Halfway through setting up her new family law clinic, Beth realizes she has no outside tools to list and says so. She wonders whether Claude will pad that part of her configuration with plausible suggestions that she would then have to hunt down and delete.

The `/legal-clinic:build-guide` skill, in the legal-clinic plugin of Anthropic's claude-for-legal repository, tells Claude not to. Its instruction for writing the practice-area guide reads: "Fill every section from the supervisor's answers. Leave a section empty only if the supervisor said so — do not invent content."

Claude is therefore told to build each section from what Beth answered in the interview. Her Cross-plugin checks section may stay empty because she said there was nothing to put in it. A section she did answer should be filled in with her answers and nothing made up.